# Default Settings for the Memory Toolset on a Bedrock Agent

The Anthropic Terraform provider, which is in public beta, manages Claude Managed Agents resources as code. Its `anthropic_beta_bedrock_agent` resource represents a Managed Agents agent on Amazon Bedrock. One kind of entry in the agent's `tools` list is `memory_toolset_20261030`, a set of seven memory tools: `memory_list`, `memory_read`, `memory_search`, `memory_write`, `memory_str_replace`, `memory_append` and `memory_delete`.

Settings that apply to the whole set go in `tools.memory_toolset_20261030.default_config`. This object has two attributes, and both are optional: the Boolean `enabled` and the nested object `permission_policy`.

## The `enabled` flag

The flag decides whether the memory tools are enabled and available to Claude by default. When it is not specified, it defaults to true. Deleting the flag later is a different case from never writing it: removing `enabled` from the configuration keeps the current value. That retained value can be reset, however, when the list entry is edited or moved.

## The `permission_policy` object

A permission policy controls whether tool calls are auto-approved or require confirmation, and the one in `default_config` is the default for the memory tools. It offers three optional nested attributes, `always_allow`, `always_ask` and `auto`. None of the three has fields of its own, so each is written as an empty object.

```terraform
tools = [{
  memory_toolset_20261030 = {
    default_config = {
      enabled           = true
      permission_policy = { always_ask = {} }
    }
  }
}]
```

The defaults for `default_config` as a whole are `enabled` true and `permission_policy` `always_allow`. An entry in the toolset's `configs` list overrides these settings for a single tool.